**403 on a mark, 404 on the list: how customers apply decides the meaning**

A 403 error on a request that marks a customer for Enterprise Frontier Safeguards (EFS) has two readings on Claude Platform. When your customers apply to Anthropic directly, your platform neither receives the eligibility list nor marks anyone, so that 403 is expected, as is a 404 error on the newest list version. Neither needs a fix. In any other case, take the 403 to your Anthropic account team.